Midway through a manual session of listing service accounts, Anthropic's Admin API may start answering 401 to requests that succeeded earlier. With a token from an interactive `ant` CLI login under the `org:admin` scope, this is expected, because those OAuth tokens last only a short time. Replace the value in the shell's `ANTHROPIC_AUTH_TOKEN` by repeating the export, which calls `ant auth print-credentials` for the `admin` profile:

```bash
export ANTHROPIC_AUTH_TOKEN=$(ant auth print-credentials --profile admin --access-token)
```